**Where does effort go in an agent config, and how high should I set it?**

*Running a document Q&A agent on Claude Fable 5.2 through Claude Managed Agents. I looked for a top-level effort option and assumed the highest level is always best.*

Effort sits on the agent's model field, next to the model ID:

```
model: {"id": ..., "effort": ...}
```

For a Managed Agent (beta) that answers one question at a time, raising effort above the model's default is a recommended way to gain accuracy, in place of adding checker agents or second model calls. Highest is not automatically best, though. On Claude Fable 5.2 and Claude Mythos 5.2, go above `high` only where you have measured a gain, so compare results on your own questions before moving past that level.